**Q: What's a "safety assessment committee"? It shows up in the protocol template in Anthropic's clinical-trial-protocol skill.**

A: It is a group of individuals chosen by the sponsor to review safety information in a development program for Investigational New Drug (IND) safety reporting purposes. Its scope is the whole program, meaning across trials, INDs and other sources. The definition belongs to the FDA and appears on page 4 of the FDA Draft Guidance for Industry "Safety Assessment for IND Safety Reporting." The NIH/FDA Phase 2 and 3 protocol template bundled with the clinical-trial-protocol skill, in Anthropic's anthropics/healthcare GitHub repository, quotes that passage in a footnote.